A ski-rental chain runs a booking chatbot on Claude Models on Google Cloud (Anthropic managed), the Claude API run by Anthropic and reached through a Google Cloud project. The team wants the model to run only in the United States. A developer spots `locations/global` in the request URL and plans to point `ANTHROPIC_GOOGLE_CLOUD_LOCATION` at an American value instead.

That change targets the wrong setting. The location in the URL is separate from where inference runs, and it should remain `global`. US-only inference is requested with `inference_geo: "us"`, and it has to be set on each request. So the chatbot keeps its base URL and location untouched, and every call it makes to the Messages API, whether it answers a question about boot sizes or confirms a pickup time, carries `inference_geo: "us"`.